Look at an endpoint like `https://{resource}.services.ai.azure.com/anthropic/v1/*` for Claude on Microsoft Foundry, and the first part of the host is a name you get during provisioning. The object behind that name is also what you place in an Azure Virtual Network when network access should be limited, and it must sit in an Azure region that offers the Claude model you want. It is the Foundry resource. Three routes lead to one: picking an existing resource, creating it directly, or letting a new Foundry project create it.